`items.multiagent.coordinator` is a nested block in the `anthropic_beta_agents` data source of the Anthropic Terraform provider, a public beta provider that manages Claude Managed Agents resources as code. The block sits inside each returned agent's `multiagent` orchestration configuration and has exactly one attribute, which is read-only:

```text
items.multiagent.coordinator
  agents (Attributes List)
```

The `agents` list names the agents that the coordinator may spawn as session threads. Each of those agents is resolved to a specific version.